A technical writer, Henrik, maintains a Claude Code plugin whose hook checks files in whichever repository a teammate has open. His current version hard-codes the path of his own checkout, which is useless to people working on other projects.

The plugin path variable for this job is `${CLAUDE_PROJECT_DIR}`. It is usually the directory the Claude Code session started in, so it normally points at the project the user launched Claude Code from. Henrik writes it into the hook's command, where Claude Code substitutes the path, or has his script read it, since it is also exported to hook processes.

The two sibling variables describe the plugin instead of the project: `${CLAUDE_PLUGIN_ROOT}` is the plugin's install directory, and `${CLAUDE_PLUGIN_DATA}` is its directory that survives updates.